**`pluginConfigs` and the settings Claude Code honors for it**

`pluginConfigs` holds plugin option values in Claude Code settings. Version 2.1.207, dated July 11, 2026, stopped reading it from the project-level `.claude/settings.json`. After that change only three places were honored for plugin option values: user settings, settings supplied with `--settings`, and managed settings. Values left in the project-level file were no longer picked up.